**Why did the second Claude review on my PR say so much less than the first?**

*I pushed a small follow-up commit and Claude Code Review ran again by itself, but it posted far fewer comments. Is it broken?*

That is expected. Claude Code Review is the managed service that reviews GitHub pull requests in repositories your Claude organization has turned it on for. When a later review starts on its own, for example after a push, it concentrates on what changed since the last review. It also posts fewer nits (🟡, minor issues worth fixing) and fewer pre-existing findings (🟣, bugs that were in the codebase before the pull request). If you want a review of the entire pull request instead, post `@claude review` as a top-level comment.